**Staging inputs is the orchestrator's job on your own infrastructure**

An agent asked to fix a bug needs the code on disk when its tools start. In a Claude Managed Agents (beta) `cloud` environment, Anthropic handles that by mounting `file` and `github_repository` resources. A self-hosted sandbox gets no such mount, so your orchestrator performs the clone or download ahead of dispatch. To tell it what to retrieve, pass pointers when the session is created, through the `metadata` argument:

```python
sessions.create(metadata={...})
```